**Q: Claude Code is only for a person typing in a session, right? I'd like to use it in our CI/CD pipeline.**

It isn't limited to that. Claude Code can be run programmatically with the Agent SDK, which is the route to take for CI/CD and for automation generally.

If you came to this question from working with subagents, keep the two features apart. A subagent is a specialized assistant that handles one type of task in its own context window, and subagents work within a single session. They help when a side task would flood the main conversation with logs or search results. For having a pipeline or other automated process run Claude Code, look to the Agent SDK.